Sometimes a Claude Enterprise owner needs every member's cloud scheduled tasks to stop starting new runs, something the beta IP allowlist doesn't do even for users it blocks. One switch in claude.ai handles all members at once, although Claude in Slack's own scheduled tasks may continue afterward. The owner finds it under **Organization settings**, on the **Capabilities settings** page, within **Remote sessions**, and turns off the setting named **Scheduled tasks**.